**Before the scoping conversation with my team, could someone lay out the full menu of things an eval hillclimb may edit in a Claude app?**

The `/claude-api hillclimb` workflow, which repeatedly changes an app and re-runs a fixed eval, offers levers in three groups:

- **Prompt side:** the system prompt, a specific skill or instruction file that the agent reads, and tool descriptions.
- **Configuration:** model choice and API parameters such as `effort`, `thinking` and `max_tokens`.
- **Code:** the agent loop or harness code itself.

"All of the above" is also a valid answer, meaning whatever moves the target. The scope you agree on up front is recorded and defines what gets edited each round. You will also be asked which parts of the prompt or code are off-limits, and that list is a hard constraint.